A product manager who needs a status update shaped for a particular readership and reporting rhythm can get one from Claude by typing a slash command followed by the update type and the audience:

```
/stakeholder-update <update type and audience>
```

That command runs the stakeholder-update skill. It ships inside the Product Management plugin that Anthropic publishes in its anthropics/knowledge-work-plugins repository on GitHub, a plugin designed primarily for Cowork that also works in Claude Code.